The settings screen of a museum's audio-guide tool has three blank fields that the Java developer must map onto an agent's GitHub checkout: which project, where it should appear, and what grants access. She is unsure which builder method takes which value.

In Claude Managed Agents, a repository is mounted into a session (one run of an agent) through the beta class `BetaManagedAgentsGitHubRepositoryResourceParams`, and each of her fields has one matching method:

- `.url(...)` takes the repository URL, such as `"https://github.com/org/repo"`.
- `.mountPath(...)` takes the path where the repository is mounted, such as `"/workspace/repo"`.
- `.authorizationToken(...)` takes a GitHub token, such as `"ghp_your_github_token"`.

```java
var guideRepo = BetaManagedAgentsGitHubRepositoryResourceParams.builder()
    .url("https://github.com/org/repo")
    .mountPath("/workspace/repo")
    .authorizationToken("ghp_your_github_token")
    .build();
```

The token is GitHub's, separate from the Anthropic credentials that `AnthropicOkHttpClient.fromEnv()` reads from the environment. The finished object goes to `.addResource(...)` when she creates the session.